Rapid7 Bulk Export is a plugin listed in the Claude marketplace. Its stated purpose is to export Rapid7 InsightVM vulnerability data and analyze it via SQL queries. The name therefore covers two jobs: getting the vulnerability data out of InsightVM as an export, and then examining that data with SQL. The listing appears at claude.com/marketplace/plugins/rapid7-bulk-export and carries an "Add to Claude" button.